Everything created on users' machines from a chosen date onward can be listed with one lower time bound and a page size. For a Claude Enterprise organization, send the date as an RFC 3339 timestamp with a UTC offset in `created_at.gte`, set `limit`, and authenticate with a Compliance Access Key holding `read:compliance_user_data`:

```bash
curl --fail-with-body -sS -G \
  "https://api.anthropic.com/v1/compliance/apps/sessions/local" \
  -H "x-api-key: $ANTHROPIC_COMPLIANCE_ACCESS_KEY" \
  -H "anthropic-version: 2026-10-21" \
  --data-urlencode "created_at.gte=2026-07-01T00:00:00Z" \
  --data-urlencode "limit=100"
```

The endpoint being called is the Compliance API's local session list, which returns metadata rather than transcripts.